**Should a tool be open to both kinds of call?**

Enabling both routes for every tool looks flexible, yet it tells the model less about how each tool should be used. With programmatic tool calling on the Claude API, where a model such as `claude-sonnet-5-6` can call tools from code in a code execution container, clearer guidance comes from picking one route per tool. A tool meant for scripts gets `["code_execution_20260120"]`, and a tool meant for traditional tool use gets `["direct"]`. That choice goes in the tool definition's `allowed_callers` field. Listing both values together is accepted by the API, though choosing one is the recommendation.